**Moving to Bedrock: do we lose app-triggered summaries?**

*A colleague says betas like the one that summarizes a conversation on request never leave Anthropic's own API. We're migrating to `bedrock-runtime`.*

Your colleague is wrong about this feature. On-demand compaction (beta `compact-2026-09-04`), where your application asks Claude to summarize a conversation, is offered in beta on the Claude API, Amazon Bedrock, Claude Platform on AWS, Microsoft Foundry, and Claude Models on Google Cloud in both its Anthropic managed and Google managed forms.

Your target has one special rule. On Amazon Bedrock's `bedrock-runtime`, the feature is available in beta through the InvokeModel API, and the beta has to be sent in the request body. Adjust any code that supplies it some other way before you migrate.